**OAuth 2.1 Section 7 in MCP authorization**

OAuth 2.1 Section 7, "Security Considerations", sets out security best practices that the Model Context Protocol (MCP) authorization specification, version 2026-07-28, makes mandatory. Implementers of MCP clients and MCP servers MUST follow those practices. The obligation is additional: MCP also states security requirements of its own, on matters such as token audience validation, token theft, communication security and redirect handling. The OAuth 2.1 text that MCP cites is the IETF draft `draft-ietf-oauth-v2-1-13`.